To guess what each request costs, the developer of a plant-identification chatbot counts characters in the replies and multiplies by a rough rate. He has no access to the account's usage and cost reports, and the app stores nothing except Claude's answer text.

The Claude API response carries what he needs in `response.usage`. When the reports are unavailable, logging `response.usage` is the measurement channel for every later cost change. Adding that logging counts as a free-win diff, the category of change that does not lower output quality, and it ships as its own change ahead of the levers it will measure.

The same field serves his tests. A minimal eval runner passes a frozen set of inputs through one configuration and records each output plus `response.usage`, which lets it report cost per task next to pass rate.